**Matching a Cowork need to an Enterprise role capability**

To keep tasks running across desktop, web, and mobile, a member needs them on Anthropic's infrastructure rather than a personal computer, which a Claude Enterprise custom role allows through "Cowork in the cloud." Using chat and Cowork combined in the new unified Claude experience falls under "Chat and Cowork unified." Plain access to Claude Cowork comes from the capability called Cowork. This three-way distinction has a limit: it ends once an organization passes its deprecation date for the separate chat and Cowork experience, if it has one.